**Q: The Claude Cookbooks latency sweep counts 15,172 attempts but ran 15,246. I assume the missing ones are mostly retried requests?**

No, retries are the smaller group. In the `sweep.jsonl` results of the Claude Cookbooks latency optimization notebook, two rules left attempts out, and the cold-cache rule accounts for most of them:

- cold cache on the first request: 67
- a request was tried again: 7

Together these make up the 74-attempt gap between the 15,246 attempts run and the 15,172 that count. Every line in `sweep.jsonl` ran with prompt caching on. By contrast, the companion file `baseline.jsonl`, which ran with caching off, left out none of its 462 attempts.